A craft brewery's agent remembers past batches between sessions, including which recipes ran and what the brewers thought of them. On learning that memory changes are restricted in locked-down sandboxes, the developer starts sketching a separate database as a replacement.

That rebuild isn't needed if the notes live in a mounted memory store. In Claude Managed Agents (beta, header `managed-agents-2026-04-01`), mounted memory stores keep working in cloud sandboxes with `limited` networking. The memory store restrictions apply only to Claude API calls.

What deserves a look is any sandbox code that reaches `api.anthropic.com` and changes a memory store with an API call. Deleting a memory store that way, for example, fails with a key from any Claude organization, including the one that runs the session. The developer can leave the mounted store in place and move only those API calls out of the sandbox.